A tutoring marketplace's scheduling agent can create sessions but keeps double-booking tutors, since it has no way to see what is already on the calendar. The developer has been pasting the day's schedule into the prompt by hand.

An agent on the Claude API gains another capability when a further definition is added to the `tools` array. Each definition has a `name`, a `description` and an `input_schema`. Placing `list_calendar_events` beside the existing `create_calendar_event` lets Claude check the schedule before creating an event that avoids conflicts.

In the Anthropic Python SDK:

```python
tools.append({
    "name": "list_calendar_events",
    "description": "List all calendar events on a given date.",
    "input_schema": {
        "type": "object",
        "properties": {"date": {"type": "string", "format": "date"}},
        "required": ["date"],
    },
})
```

Pass `tools=tools` on each `client.messages.create` request. The application code still runs the tool, so it needs a branch that handles the new name.